**Q: What does a sparse worktree config for Claude Code actually look like? My `.claude/settings.json` already has permission rules and I don't want to lose them.**

Keep the file and add a `worktree` key next to what is already there; don't overwrite it. With existing `permissions.deny` rules, the result looks like this:

```json
{
  "permissions": {
    "deny": [
      "Read(./**/vendor/**/*)"
    ]
  },
  "worktree": {
    "sparsePaths": [
      ".claude",
      "packages/api",
      "packages/shared"
    ]
  }
}
```

When Claude creates a git worktree with this configuration, it checks out `.claude/`, `packages/api/`, and `packages/shared/` rather than the full tree. Root-level files such as `package.json` come along as well. The paths are relative to the repository root, so swap in your own directories, for example `src/backend` in a single-tree codebase.